Three regional offices, three rows in the report, and the same plugins in every row. The developer at a veterinary clinic chain loops over the linked organizations under the company's Claude Enterprise parent organization, calling the Admin API's Plugins API once per loop with a Compliance Access Key that covers the parent. The loop variable never reaches the request.

A Plugins API read returns data for one organization per call. With a key that covers the parent, the default is the linked organization in which the key was created, which explains the repeated rows. The fix is to add the `organization_id` query parameter on each pass. It accepts either a linked organization's UUID or its `org_`-prefixed ID:

```
?organization_id=91012d09-e48b-438e-a489-1bebfd8fa6f9
```

The `uuid` values from `GET /v1/compliance/organizations` can drive the loop. These reads need the Compliance API on and `read:compliance_org_data` on the key.